**`events FILE`: two ways the wait can run out**

`axt-verify events FILE` verifies Access Transparency events you already hold against the transparency log (beta), waiting up to a minute for a covering checkpoint. If no published checkpoint covers an event's index within the wait, it exits `3`, and you run it again later. Seeing that same event uncovered on two runs at least a day apart is a verification failure. If the latest checkpoint covered the index when the check started and no inclusion proof is served before the wait ends, it exits `1`.